Three operations in a community radio station's playout system are called `read`, `queue/next` and `mcp__playlist`. The volunteer developer wants a Claude Managed Agents (beta) agent to call them as custom tools, which are tools his own code runs, and all three names break the API's rules.

A custom tool's `name` holds 1–128 characters drawn from letters, digits, underscores and hyphens, so the slash in `queue/next` is not allowed. It can't equal a built-in agent tool such as `bash` or `read`. The prefixes `mcp__` and `ant__` are reserved. No two tools on the same agent may share a name, either.

Names like `read_track`, `queue-next` and `get_playlist` satisfy every rule:

```json
{
  "type": "custom",
  "name": "read_track",
  "description": "Return the details of one track by ID.",
  "input_schema": {
    "type": "object",
    "properties": { "track_id": { "type": "string" } },
    "required": ["track_id"]
  }
}
```

The declared `name` must match the tool the worker registers.